Amazon Bedrock, Amazon Bedrock (bedrock-runtime), Claude Models on Google Cloud (Anthropic managed), Claude Models on Google Cloud (Google managed) and Microsoft Foundry each support streaming refusals through one API, the Messages API. There the status is available and every model is covered. A streaming refusal occurs when a safety classifier stops a response during streaming and the stream closes with `stop_reason` `"refusal"`. Managed Agents has no listing for this feature on any of these five platforms.